**Q: Which decorator registers a prompt in a Python MCP server, and what should the function give back?**

Use `@mcp.prompt`. Applying that decorator to a function in your Python Model Context Protocol (MCP) server defines the function as a prompt that clients can request. The function returns formatted messages ready for the AI model, which fits what an MCP prompt is: a set of user and assistant messages. Any arguments the client provides arrive in the decorated function as keyword arguments, so a prompt expecting `doc_id` receives the value from a client dictionary such as `{"doc_id": "plan.md"}`. On the client side, a Python `get_prompt` method reads the returned messages from `result.messages`.